**Reading the "Connected over protocol" line**

```text
Connected over protocol 2026-07-28 with tools: ["get_alerts", "get_forecast"]
```

A line like this reports two things: the Model Context Protocol (MCP) version negotiated with the server, and the tools the server makes available, here the weather server's `get_alerts` and `get_forecast`. It appears once the server has been started and connected. If `ANTHROPIC_API_KEY` is set, an interactive chat follows, where the user types queries, watches tools execute and reads Claude's responses. This is the startup output of the Rust client in the MCP "Build an MCP client" tutorial.